# Checklist: before moving self-hosted runners to Claude Code v2.1.345 or later

Use this list if you operate runners for a Claude Code self-hosted environment, a public beta on Team and Enterprise plans that executes cloud sessions inside your network.

Begin with a trial. Update a single runner in a test environment and check that a session can commit, push, and resume. Then complete every item that matches your setup, and only afterward update the rest of the fleet.

- **Do you use company root certificates?** Version 2.1.347 is stricter about them. When the test runner fails to register, have the certificate reissued and swap out the old copy.
- **Can sessions end with unsaved work?** Save it in your `post-session` hook, covering every exit reason. Runners that use `--push-outcome-on-release` should give each session a new disk.
- **Does the runner image's managed settings file contain Amazon Bedrock or Google Cloud settings?** Delete them, unless you want sessions billed to your cloud account.
- **Do you run with `--trust-workspace false`?** That option ignores a repository's hooks. Add any hooks that block tool calls to managed settings: the file in the runner image, plus server-managed settings if you have them.
- **Do you wrap Claude Code or `git` in a script?** The wrapper should forward every argument that you don't block on purpose and every environment variable except your own secrets.
- **Do sessions use your own API key or an LLM gateway?** In that case, keep your Claude Code wrapper's list of variables. Add `CLAUDE_CODE_IGNORE_PERSISTED_TRUST` to it, along with the variables that the v2.1.339 and v2.1.341 entries name. Also update any copy of Claude Code that the wrapper starts.

The changelog describes other changes, such as those to the sandbox, plugins, and permission rules.